Another AI service may have stored your name, location, job, family and interests, along with your projects, goals and recurring topics. It may also know your tools, languages and frameworks, the preferences and corrections you gave it, and response instructions on tone, format and style such as "always do X" or "never do Y". To gather all of these, plus any other stored context, use the export prompt that Anthropic recommends for a Claude memory import. Claude may not keep non-work personal details, and the experimental import may not incorporate everything.